Part D of the firm-associate path in the `/cold-start-interview` skill, in Anthropic's claude-for-legal litigation-legal plugin, handles document review setup. Claude first asks whether the user has a privilege-log format, a chronology format or a review-protocol document to share. If not, it asks about the eDiscovery platform (Everlaw, Relativity, DISCO, Aurora), the review protocol (coding categories and who makes privilege calls), the privilege log format, and key custodians and date range. It also offers to write the review protocol and priv-log format up as a standalone reference for a review team.